**I pay for Claude Max as an individual. Am I stuck with the bot, or can a real person look at my problem?**

You can reach people. Claude Pro and Max subscribers are in the group with full support access, along with owners on Claude Team and Enterprise plans and Admins of Claude Console organizations. Full access means three things: every article in the help documentation, Fin (Anthropic's AI support bot), and further help from the human Product Support team.

In practice you begin by chatting with Fin in the support messenger. When your issue calls for more investigation or for input from Product Support, Fin hands it over. The team answers in writing, since Anthropic doesn't provide phone or live chat support.